**Where known inconsistencies in Zoom's React Native Meeting SDK wrapper are recorded**

A developer who finds that the docs, example code and bridge code of Zoom's React Native Meeting SDK wrapper disagree can check a list of such mismatches. The observations were drawn from analyzing the wrapper's package and code artifacts. They are kept in the Meeting SDK skill of the Zoom plugin, a partner-built Claude plugin for planning, building and debugging Zoom integrations that is published in the anthropics/knowledge-work-plugins repository on GitHub. Within the skill's React Native troubleshooting folder, the file is `deprecated-and-contradictions.md`, and its title is "Deprecated and Contradictions Notes".